A screenplay-feedback service sends long scripts to Claude and exports traces with full content. Its developer knows that their monitoring platform accepts only so much data per record and wants the exported records to fit.

A Claude API OpenTelemetry destination, the configuration that delivers spans (records of model requests and tool uses) to an observability platform, has a setting for this: **Maximum content size in MB**. It is optional and appears under **Advanced** in the **Traces** section when **Span content** is **Full content**. The value is the most content that the API sends in each span.

The Claude Console prefills it according to the selected **Provider**. The developer compares that figure with what their platform accepts and adjusts it to fit. Leaving the field empty makes the API send as much content as it allows.